**More tool requests than tool spans**

Comparing a Managed Agents session's events with its trace, a QA tester named Rashid finds twelve tool requests and only eight tool entries from the API. He is about to file a bug.

The Claude API deliberately emits no OpenTelemetry tool span, such as `anthropic.tool_use <tool>`, in these Managed Agents cases:

* The tool runs in a self-hosted sandbox. The worker in the Anthropic SDK runs the tool and emits its span instead.
* The agent uses a multiagent tool or the advisor tool.
* The server denies the use under the `auto` permission policy.
* The application denies the use in a `user.tool_confirmation` event.

The API also emits none for a tool that the application runs, such as a custom tool. Rashid should check his four missing entries against these cases, and look for sandbox tools among the worker's SDK spans.